The Keycloak realm stands in for the `resource` check, which Keycloak doesn't perform on workload authorization grants from self-hosted Claude Managed Agents. Its boundary is narrow: the agents of a single deployment, and a single MCP server with a single tenant. Adding a second MCP server or a second deployment means creating another realm. Sharing is risky, because in a shared realm a token obtained by one MCP server can be accepted by another.